**Our cloud team ran the setup file for the S3 bucket. Can an admin from our sister company's Anthropic organization finish the connection for us?**

No, not if your organization's workspaces are the ones that will use the bucket. With customer-owned storage for Enterprise Frontier Safeguards (EFS, in beta), the IAM roles that give Anthropic access to your Amazon S3 bucket accept the ID of only one Anthropic organization: the one whose workspaces will use that bucket.

Have an Organization Admin sign in to the Claude Console in that organization before connecting. From there, the admin opens the Data retention page, selects **Organization** at the top, and continues under **Storage destinations**. A different person can still run the setup file in AWS.